Match-report agents at a sports statistics site run on Kubernetes, with servers that scale with game-day traffic. After restoring the database, the on-call engineer runs her usual upgrade command and finds that the stopped servers stay stopped.

This is expected in self-hosted Claude Managed Agents. With autoscaling, the usual `helm upgrade` doesn't start stopped servers, and a separate two-step procedure, "Autoscaled servers", is what starts them.

Two more rules apply at this stage. She runs `helm upgrade` on the server chart only. Upgrading the sandbox chart starts sandboxes, and those must wait until she has repeated the pauses, forced stops, archives and deletes that the restore undid, copied files and protected the volumes. Also, if `helm upgrade` fails although the servers are ready, she fixes the failure before continuing.